**Who executes a tool when Claude asks for one?**

Client tools on the Claude API run in the developer's code. Claude signals a call by placing `tool_use` blocks in its response, and the application is then responsible for executing each requested tool and returning the outcomes, failures included, as `tool_result` blocks. Two ways exist to cover that responsibility. Hand-written handling fits projects that want custom control over tool execution. A project with no such requirement can hand both jobs, running the tools and sending back the results, to the SDK's tool runner.